**Q: Non-root OpenShell sandbox, docker driver, no `policy_advisor.md` anywhere. Why?**

The openshell-policy project in anthropics/claude-quickstarts traced this on NVIDIA OpenShell 0.1.2. It created a sandbox from a non-root image (user 1000) and looked for the policy advisor guide at `/etc/openshell/skills/policy_advisor.md`. The file was missing from the workload container and from the supervisor container as well.

By the project's account, `install_static_skills()` writes under `/` of whichever process runs it. Under the docker driver the workload runs non-root with no capabilities, so it could not create `/etc/openshell`, and no error was logged. The project expected the guide and `AGENTS.md` to be present in the workload.